**Q: I always assumed the only way to get data from an MCP server into the model was to have the model call a tool. Is that right?**

No, tools are not the only route. The Model Context Protocol (MCP) also has resources, which let an MCP server expose information that can be included directly in prompts. With a resource, the data does not have to be fetched through a tool call. The client reads the resource from the server and places its content in the prompt that goes to the AI model.

This is a more efficient way to provide context to AI models. If your server holds documents that a user wants to ask about, exposing them as resources means the document text can travel with the question itself.